The Quarterly Business Review, in the metrics-review skill of Anthropic's product-management plugin, lasts 60-90 minutes and brings together product, engineering, design and leadership. It covers scoring of the quarter's OKRs (Objectives and Key Results), trend analysis over the quarter for all L1 metrics (the product's health indicators), and year-over-year comparisons. Competitive context, meaning market changes and competitor movements, is also reviewed, along with what worked and what did not. The resulting action is to set OKRs for the next quarter and adjust product strategy based on what the data shows.